Oren has realigned the email fields in Okta and finished cleanup. Before telling the hotel group's managers that Claude works again, he wants to test it properly.

To verify a fix for an Okta SSO/SCIM email mismatch on a Claude Enterprise plan or a Console organization using SCIM provisioning, he starts with a sample of provisioned people. For each one, the email in the provisioning log should match the email format that single sign-on (SSO) sends.

Next, he asks an affected manager to clear browser cookies for claude.ai and log in via SSO. She should land directly in the organization's workspace without error. If emails are updated but she still can't log in, Oren looks for rogue free organizations or ghost accounts, meaning seats provisioned with the wrong email. She clears cookies and retries, and Oren contacts Claude's Support team if the problem persists.